Having a token for Asana is one half of the setup in Claude Tag; Claude also has to know how to call Asana's API. That knowledge comes from a plugin. Admins should therefore pair the Claude Tag Asana connector, which lets Claude file tasks and pull project status, with the Asana plugin from Anthropic's plugin marketplace.